**`renderExistingVideos` for mid-session joins (Zoom Video SDK for Web)**

`renderExistingVideos` is a helper in the Zoom plugin's video-sdk/web skill, in Anthropic's knowledge-work-plugins repository. It is run after joining because existing participants' videos don't auto-render when a user joins mid-session in the Zoom Video SDK for Web. The function waits 500 ms, loops over `client.getAllUser()`, and attaches video for every user whose `bVideoOn` is true, skipping the current user.

```javascript
const renderExistingVideos = async () => {
  await new Promise(resolve => setTimeout(resolve, 500));

  const users = client.getAllUser();
  const currentUserId = client.getCurrentUserInfo().userId;

  for (const user of users) {
    if (user.bVideoOn && user.userId !== currentUserId) {
      const element = await stream.attachVideo(user.userId, VideoQuality.Video_360P);
      document.getElementById(`video-${user.userId}`).appendChild(element);
    }
  }
};
```